A lower cost per ticket with no change in accuracy was the outcome for Claude Sonnet 5 in Anthropic's support-desk evaluation, where the migration started from Claude Sonnet 4.6. The saving came from checking the prompts against the newer model for text aimed at a different one. That check is the prompt audit, which Claude Code offers through `/claude-api prompt-audit`.